Claude Design sets no strict limits on how many users an organization can onboard at once. Even so, Anthropic recommends a phased rollout, beginning with design system setup by a few designers and expanding through the design team and product functions to the broader organization, to ensure quality and successful adoption.